**We use Claude Platform on AWS and need more than the Scale-tier numbers. A colleague on the direct Claude API said to contact sales. Same process for us?**

Both routes start on the Rate limits page in the Claude Console (`platform.claude.com/spending/rate-limits`). Your colleague's advice fits the direct Claude API: limits above Scale belong to the Custom tier, and you contact sales through that page to get them.

On Claude Platform on AWS, and on Claude Models on Google Cloud (Anthropic managed), use **Request higher limits** on the same page if it's shown to you. Don't read too much into the tier label there. On those two platforms the page displays **Custom tier** for every organization, whatever its actual usage tier.